**Briefing for an engineering manager: who does what with self-hosted Claude Managed Agents**

Running the server yourself creates a few recurring duties, and each needs an owner.

**Obtaining access.** Someone contacts the Anthropic account team to request it. Staff who are members of a Claude Console organization that already has access sign in to the Claude Console and switch to that organization.

**Verifying a settings change on Docker Compose.** The settings are in `compose.config.yaml`, beside `docker-compose.yml` in the extracted archive. The owner runs `docker compose restart cma-server` from that directory, then looks for `healthy` in `docker compose ps cma-server`. A successful restart command proves little, since it succeeds even when the server can't start.

**Verifying a settings change on Kubernetes.** After the Helm upgrade that carries the change, the owner runs:

```bash
kubectl -n cma-server rollout restart deployment -l anthropic.com/role=server
kubectl -n cma-server rollout status deployment -l anthropic.com/role=server --timeout=5m
```

Schedule this for a time when the owner can fix a failure right away. If the new servers can't start, the old ones retain the old settings only until their own next restart.

**Adding credentials on Compose.** A new credential variable takes three actions: name it in the `cma-server` service's `environment:` list in `docker-compose.yml`, give it a value in `.env`, and run `docker compose up -d`. A restart won't do, because it doesn't reread `.env`. The owner also declines requests to set a variable for something that belongs in the settings file, unless Anthropic's documentation directs it. If the file depends on that setting, `docker compose up` can fail and leave the server down.

**Carrying edits across Compose upgrades.** The new release ships a replacement `docker-compose.yml`. Before starting its stack, the owner re-adds the team's `environment:` names and any credential-file lines in the `x-server-mounts` list.